**Sketch MCP server: iterating on existing designs**

Sketch's MCP server supports expanding and iterating on existing designs with Claude, according to the Sketch listing on the Claude marketplace. The listing gives two examples of that work, trying out new directions and generating alternative flows, and adds "and more". The server is part of the Sketch Mac app and operates on documents that are open there.